A health economist wants her trial forecast to include charts and a version of the report that opens in a browser. She also has a dataset stored in Parquet format that she would like to feed in, and she asks what extra software these need.

The clinical-trial-forecast skill in Anthropic's anthropics/life-sciences repository has three optional Python packages, listed in its `requirements.txt`, and each one matches one of her wishes. Figures call for matplotlib. The HTML report, `forecast_report.html`, calls for the markdown package. Parquet input to the script `scripts/add_data.py` calls for pyarrow. These are separate from numpy, scipy and pandas, which the model step needs. Because the skill installs nothing itself, she has to make the optional packages available on her own. A colleague who wants none of these three features can skip all three packages.